Suppose Claude has called a tool on a Model Context Protocol (MCP) server to research a topic or process some data, and the screen shows no change while the work goes on. The user typically gets no output before the operation ends and has no way to know if the tool is still running or has stalled. The remedy in MCP is logging and progress notifications, which report what is happening while the tool runs.